An IT manager wants Claude to file and update tickets in the company tracker as routine work, and never to publish a package. His teams use Claude Desktop on 3P in Auto mode, where a safety classifier reviews Claude's actions and blocks those it judges risky.

The `autoModeRules` key tunes that classifier. This value describes the internal service, adds one allow rule and adds one block rule:

```json
{
  "autoModeRules": {
    "environment": [
      "$defaults",
      "Key internal services: the ticket tracker at tickets.example.corp"
    ],
    "allow": [
      "$defaults",
      "Creating and updating tickets in the ticket tracker is allowed: routine support work"
    ],
    "hard_deny": [
      "$defaults",
      "Never publish a package"
    ]
  }
}
```

Each list starts with `"$defaults"`, which keeps the built-in rules. An `environment`, `allow`, or `hard_deny` list without that entry can replace them, so he should keep it first when he adds his own lines.